**Remote MCP server: where it reaches Claude users**

The remote MCP server behind a Claude plugin's connector is the developer-hosted service that gives Claude access to the developer's product. After it goes live, people can use that product from three places: Claude chat, Cowork, and Claude Code. Chat covers web, desktop, and mobile, so one live server makes the product available across all of those surfaces.